An agent loop on the Messages API can run into this symptom: a `role: "system"` message is added to `messages` right after the tool results, and the model does not act on it. On Claude Sonnet 5.5 and Claude Haiku 5.5, a possible cause is their training against prompt injection through tool results. Because of that training, a mid-conversation system message in that position can be read as text that shouldn't be trusted, so these models might disregard what it says.